**I wrote my AI ethics commitments last year during the Claude Academy course for K-12 teachers. That job is finished, isn't it?**

The course would say it isn't. AI Fluency for K-12 Educators treats ethical AI use as continuous, so the commitments you drafted are meant to be revisited. It names three kinds of change that should send you back to them: your students, your context and your tools. A new class, a different role or a different AI tool is each a reason to reread what you said you would not delegate, when you find AI useful, and what you do when you're unsure. The course has you keep these commitments in the context document from The 4D Framework lesson, so look for them there.